`paging-log.md` is the file in Anthropic's oncall-kit that holds the reasoning for every page or no-page decision made by the Claude on-call agent, together with the exact criteria evaluation. An engineer who was paged and should not have been, or who was not paged and should have been, raises the matter in the channel. Threshold changes go by pull request to `ONCALL.md`, the kit's policy file.